**Q: I'm fairly new to Claude and still on the free tier. A friend told me I can share Claude Docs through a public-style link even without paying. Is she right?**

She is. Anthropic's Claude changelog entry dated Dec 14, 2026 lists Free among the plans that can share Claude Docs using "Anyone with the link", the option that lets people open and view a doc from its link. The same option is available on the Pro, Max, and Ultra plans. Team and Enterprise come with a condition: sharing with "Anyone with the link" is available on eligible Team and Enterprise plans, and on those plans organization Owners decide whether people can use it.